When state law would change the answer to a bar practice question, the student needs to see both results. A fixed explanation layout does this. It opens and closes with these lines:

```markdown
**Correct: C**

**Why C (UBE/majority rule):** [rule + application]

**Rule to remember:** [one-line takeaway flagging the split]
```

Between the second and third lines sit a "Your jurisdiction (X) diverges" block, giving the state rule and the answer under it, and an "On the bar exam" note. UBE stands for Uniform Bar Exam. Claude is told to use this layout by `bar-prep-questions`, a skill in the Law Student plugin of Anthropic's claude-for-legal repository.